**Q: Each round of tuning my Claude app, I rerun the old version and compare the new one against it. Fresh baselines seem fairer. Any problem?**

Yes: regenerating the reference silently changes what "win rate" means between rounds. If you are hillclimbing, meaning iterating on variants to raise an eval score, with a pairwise judge that picks the better of two outputs, the comparison target has to stay fixed.

Save the baseline's outputs to disk once, for example:

```
baseline/ref/<id>.html
```

From then on, generate fresh output only for the variant being tested, and judge it against those frozen files. Do this before the hillclimbing starts, and never regenerate the saved reference.